To keep context across several turns of a conversation with Claude, an application stores the messages itself. It adds every new message to a history array and passes that entire array, not only the latest message, in the next call. The reason is that Claude's API is stateless. The Claude Cookbook guide "Retrieval augmented generation" (July 2, 2024) has this point among its evaluation questions, and the Claude 3.5 Sonnet judge accepted an answer that demonstrated the append-and-resend approach in code.